`files` and `omitted_files` are fields of `files.json`, the index in a Compliance API ZIP archive of an Artifact version's files. They show which of the version's files the archive holds and which it leaves out. Reading them is necessary because the Download Code Artifact Content endpoint still returns `200` when some or even all of the files are left out. An Artifact can also keep content outside the version's files, and neither field shows when that content is left out.